**What to send Claude when a tool throws an exception**

A tool failure does not remove the need to answer Claude's request: the Claude API conversation still requires a tool result block for it. In Python, catch the exception around the tool call and build a block that keeps the request's ID and describes the problem as `f"Error: {e}"`. What marks this block as a failure is `is_error` set to `True`. The `except` branch for a request named `tool_request` looks like this:

```python
except Exception as e:
    tool_result_block = {
        "type": "tool_result",
        "tool_use_id": tool_request.id,
        "content": f"Error: {e}",
        "is_error": True
    }
```